Several services share one build server that Leila administers, and she asks whether another program on that machine could connect to the piece that decrypts an agent's HTTPS traffic. For srt-proxy, the standalone proxy of Anthropic's Sandbox Runtime, the security model says no. The proxy accepts only on the socket that the embedding host handed in, for example through `--listen-fd`. Terminating TLS opens nothing else. A CONNECT tunnel's TLS runs inside the proxy's own process, on the tunnel's own socket, and the decrypted connection is passed to an HTTP server that never listens. As a result, no other process on Leila's server can connect to a tunnel or reach its credentials, its TLS state or its decider, the separate process that approves each request.